A retail investor learns that a company trades at 25 times earnings and cannot tell whether that is cheap or expensive. The S&P Global plugin's earnings-preview-single skill is written with this problem in mind. Its competitor context guideline tells Claude to frame valuation relative to peers, reasoning that "A 25x P/E means nothing without knowing peers trade at 20x or 35x." P/E is share price divided by earnings per share. The same 25x sits above a group priced at 20x and below one priced at 35x. The report's figures support the comparison: Figure 7 charts LTM P/E against competitors, and Figure 8 is a competitor table that includes LTM and NTM P/E.